A managing director flips through a draft deck the night before a meeting and feels that slide seven looks weak, though he cannot say why. A checklist for that feeling appears in the formatting standards of the Pitch Agent plugin's pitch-deck skill, in Anthropic's anthropics/financial-services GitHub repository. It names four indicators of an undersized visual, all to be avoided.

The chart may occupy only a small fraction of the available space. Its text labels may be unreadable. Large empty areas may surround the visual. Or the visual may simply appear as a "thumbnail". These signs are the reverse of the skill's sizing principle that charts should occupy a substantial portion of their designated area. The director can hold slide seven against the four signs and tell the analyst precisely which one needs fixing.